Growth in token usage has a ceiling of its own on Claude Models on Google Cloud (Anthropic managed). A team preparing a launch that will sharply increase traffic to one model should know that the pace of that increase is capped for its Anthropic organization, on top of the rate limits that Anthropic manages. These caps on how fast usage of a model can grow are called ramp limits.